Developers who build on Microsoft Foundry, Google Cloud, Amazon Bedrock, or Claude Platform on AWS, as well as those who call the Claude API, can all reach Anthropic's Claude Opus 5.5. Anthropic names these five as the places where the model is offered, with its default 1M token context window, its 128K maximum output tokens, and its always-on adaptive thinking.